**Section 4.1, Overall Design: required contents**

Section 4.1, Overall Design, of the NIH/FDA clinical protocol template in Anthropic's anthropics/healthcare clinical-trial-protocol skill should include a statement of the hypothesis, the phase of the trial, the type of design, and the methods used to minimize bias. It also covers the number of study groups/arms and intervention duration, single-site or multi-site status, the name of the study intervention(s), and names of any sub-studies. Example design types given are randomized, placebo-controlled, double-blinded, parallel design, open-label, dose escalation, dose-ranging, adaptive, cluster randomized, group sequential, multi-regional, superiority or non-inferiority.